**Q: Claude for Government, Claude Desktop export zip: is it tied to our tenant in any way, or is it anonymous?**

It is labeled. The zip file that Claude Desktop produces under the **Export and import between computers** setting carries your tenant's ID, where the tenant is your agency's Claude for Government deployment. During import, that ID is checked against the tenant that the member is signed in to. The ID is a label and not encryption: the zip file itself is not encrypted, and members decide where to save it.